**When is a brand-new organization the right place to run Enterprise Frontier Safeguards, as opposed to the one a company already has?**

Use a new organization when your company has two arrangements at once: a Business Associate Agreement (BAA) with Anthropic and Legacy Zero Data Retention (ZDR). With that combination, Enterprise Frontier Safeguards (EFS, a beta offering) goes in the new organization. A warning comes with this path. Don't confirm that your current organization is free of protected health information (PHI). The rule covers both channels through which you could give that confirmation: the Verification Portal, which is Anthropic's site for applying to programs, and your Anthropic account team.